A config file states which Claude model was requested, while the response is where an eval should read the model id that it records. Cost measurement also depends on usage fields, so each case must be checked for them and the eval surface must be one that reports them. Until these verifications are done, an arm's score and cost in a cost-reduction search do not count as evidence. The records they produce are called wiring receipts.